**Q: Can I just leave `drop_block` on in production for Claude Fable 5.2 and never see prefix errors again?**

Use it only temporarily. `prefix_mismatch_behavior` decides what happens when a Claude Fable 5.2 `thinking` block comes back after the `system` prompt, `tools` or earlier messages changed. It takes two values:

- `"error"` is the default and returns a 400 error. It suits applications where a mismatch can only mean a bug in your code.
- `"drop_block"` drops the affected blocks and continues without that reasoning. It needs the `thinking-binding-controls-2026-08-01` beta header.

Dropping blocks can raise output tokens, so `"drop_block"` is a stopgap while you fix the edits. Monitor whichever signal matches your choice: the 400 errors, or the entries in `input_transformations`.